A parser in a sleep clinic's mobile app keeps crashing on one patient's overnight study. The developer wants to paste the real record into the Claude chat on a personal Max subscription, or hand it to the coding assistant in the terminal.

Neither route is covered by HIPAA readiness, Anthropic's arrangement for processing protected health information (PHI) under a signed Business Associate Agreement (BAA). HIPAA readiness excludes the Claude consumer plans: Claude Free, Pro, Max, and Ultra. It excludes Claude Code as well.

Coverage applies to eligible features of the Claude API (`api.anthropic.com`), used from a HIPAA-enabled organization with a signed BAA. The developer can send the real study through an eligible Claude API feature from that organization, or reproduce the crash in the chat or in Claude Code with an invented record that contains no PHI.